**`k12-lesson-plan-creation`, ELA, grades 3–5: what kind of writing, and what's the closing check?**

The Writing Task in this arc of Anthropic's lesson-planning skill is text-dependent, so students answer from the text itself. The sample prompt frame reads "Using evidence from paragraphs ___ and ___, explain how the author shows…" The type of writing changes with the grade: opinion in grades 3–4, and argument with evidence in grade 5. A third-grade English language arts lesson therefore asks for opinion writing, while a fifth-grade one asks for an evidence-backed argument. The closing check is the Exit Ticket, a single text-dependent question that requires inference or craft analysis.